**Every-turn scanning for preserved thinking**

Every-turn scanning means checking each request of a mixed-model conversation, one routed to several models, for prefix breaks, which are edits to content before a `thinking` block. On the Claude API it is needed because the model check runs first. A downgrade drops the blocks that the older model cannot read without judging their prefix, so an edit made on that turn reports only `model_binding_mismatch`. The break shows on the next Claude Fable 5.1 turn, and measuring only the turn of the switch would miss it.